**`bootstrapEnabled`**

`bootstrapEnabled` is a boolean Claude Desktop configuration key, available since version 1.10628.0, with a default of `true`. While it is on, the app fetches settings from the bootstrap config URL at launch and applies them. That URL points to a bootstrap server, an organization's HTTPS endpoint for per-user configuration. Turning the key off leaves the URL saved but skips the fetch. It can be set only in an MDM profile or the local configuration file.

```json
{ "bootstrapEnabled": false }
```